Claude Cowork is a desktop application in which Claude works across local files and connected apps to complete multi-step matters. As Anthropic's guide for the legal industry describes it, Cowork can read and write local documents, call connected services like iManage, NetDocuments, Box and Microsoft 365, and coordinate work across files and apps. A single task can run for minutes or hours, and the lawyer reviews the output once it is done.